# Checklist: the session is missing a repository, a credential or its first message

Use these checks when a CreateSession request in Claude Managed Agents (beta, `managed-agents-2026-04-01`) does not give the agent what you expected. Compare your body with this one:

```json
{
  "agent": "agent_abc123",
  "environment_id": "env_abc123",
  "title": "Auth review",
  "resources": [
    {
      "type": "github_repository",
      "url": "https://github.com/owner/repo",
      "authorization_token": "ghp_...",
      "checkout": { "type": "branch", "name": "main" }
    }
  ],
  "vault_ids": ["vlt_abc123"],
  "initial_events": [
    { "type": "user.message", "content": [{ "type": "text", "text": "Review the auth module." }] }
  ]
}
```

- **Are both required fields present?** A session needs `agent` and `environment_id`. The rest (`async_tools`, `title`, `resources`, `initial_events`, `vault_ids`, `budget`, `metadata`) is optional.
- **Is the agent version the one you meant?** The string `"agent_abc123"` resolves to the latest version. Send `{type: "agent", id, version}` to name a particular one.
- **Is the repository entry complete?** A `github_repository` resource must include `url` and `authorization_token`.
- **Are you looking in the right folder?** With no `mount_path`, the code goes to `/workspace/<repo-name>`, which is `/workspace/repo` above.
- **Is the right code checked out?** `checkout` takes a branch or `{type: "commit", sha: "..."}`. Leaving it out gives the default branch.
- **Does the MCP server have its auth?** The agent's `mcp_servers` entry, such as `{"type": "url", "name": "github", "url": "https://api.githubcopilot.com/mcp/"}`, declares the server. Vault credentials, meaning MCP auth and environment variables, arrive through the session's `vault_ids`.
- **Did you send a first message?** `initial_events` delivers up to 50 events at creation and starts the agent loop. It accepts only `user.message` and `user.define_outcome`.